# Five Mistaken Beliefs About Claude's Language Coverage

**"Multilingual mode has to be enabled first."** No such step exists. Every Claude model supports multilingual work, and the capability is always on in the Messages API and in Managed Agents.

**"Claude handles only the languages in the benchmark table."** Anthropic's published table lists English, Spanish, Portuguese (Brazil), Italian, French, Indonesian, German, Arabic, Chinese (Simplified), Korean, Japanese, Hindi, Bengali, Swahili and Yoruba. Claude is capable in many others: it reads input and writes output in most world languages that use standard Unicode characters. Developers should test whichever languages their use case needs.

**"Quality is the same in every language."** Performance varies. It is particularly strong in widely spoken languages. In languages with fewer digital resources Claude still keeps meaningful capabilities.

**"The benchmark shows which model is best at Korean."** The figures are zero-shot results on Global-MMLU, a multilingual extension of the MMLU test set, and each one is a percentage of that model's own English score. Claude Fable 5.2's 99.6% and Claude Haiku 5.5's 97.0% for Korean are measured against separate baselines. The intended use is to compare languages within a single model, treating gaps below about 1 percentage point as measurement noise.

**"The scores cover every question under any configuration."** All published scores were produced with adaptive thinking at the `max` effort level. They omit questions that went unanswered or that safety classifiers blocked, and for each score no more than 1.7 percent of the questions were excluded.